**I just want to talk to Claude. Where do I go?**

*I'm not a programmer. I searched for Claude and landed on pages full of model IDs, SDKs and token prices. Do I really need all that to ask it a few questions?*

You reached the developer side. For chatting with Claude, the place to go is claude.ai, at https://claude.ai.

The pages you found belong to Claude Platform, which serves developers integrating Claude into their own applications through the Claude API and its SDKs. The Claude Console at https://platform.claude.com/ is part of that side too: it is a browser tool for crafting and testing prompts. If you run into questions along the way, Anthropic's support team is at https://support.claude.com/.